**Questions and answers about the Evernote plugin**

*What is it, and where is it listed?*
The Evernote plugin appears in the Claude marketplace at claude.com/marketplace/plugins/evernote. It connects Evernote to Claude so that users can search, edit and organize notes, create new ones, and bring their knowledge into conversations.

*What is the Evernote MCP server?*
The listing uses this name for the server that joins an Evernote account to a user's AI tools. It lets those tools draw on notes, documents and files already collected, edit and organize them, and file new work back into notebooks.

*Can it find a note when the exact wording is forgotten?*
The listing says it can. Semantic search surfaces notes by what they are about, even when the user can't remember the words they used. Keyword search is also available, and it uses Evernote's search grammar to filter by notebook, tag and date.

*Can it reorganize an account, or only read from it?*
It can reorganize. The server moves notes between notebooks, adds and removes tags, and renames and re-parents tags. It also creates notebooks and Spaces.

*Does it handle to-do items?*
The listing describes this feature as "Manage tasks inside your notes." The server creates tasks and updates their status and due dates. It also finds tasks that the user owns or that have been assigned to the user, and the results can be filtered by priority.